**The Repositories table in Code Review settings**

The Repositories table in Code Review settings was improved in two ways in Claude Code 2.1.334, dated December 1, 2026. For repositories that were reviewed through their GitHub organization, it began showing the review level. The table also started opening to the repositories that you add.